For a two-week trial of a grant-writing agent, a nonprofit's developer wants setup and cleanup written down together. The agent's Claude Managed Agents (beta) sessions will each run in a pod on the group's Kubernetes cluster.

Anthropic's `cma-sandboxes` Helm chart is installed from an OCI address. With the prerequisites in place and the settings saved as `cma-values.yaml`, run:

```bash
helm install cma \
  oci://us-docker.pkg.dev/anthropic-public-registry/sandboxes/charts/cma-sandboxes \
  --version 0.1.2 \
  --namespace cma \
  -f cma-values.yaml \
  --wait
```

Follow it with the preflight check that the install guide on GitHub describes.

Cleanup takes more than `helm uninstall`. Used alone, that command deletes the network policies and leaves the sessions' sandboxes running without them. Stop the dispatcher (the component that starts session pods) and delete the sandboxes first, in the order given in the guide's Removal section.